`client.beta().organization().apps().project_tag_keys().values()` handles the values of a project tag key in the Anthropic Rust SDK. This beta resource works on the path `/v1/organizations/apps/project_tag_keys/{project_tag_key_id}/values`. `create(ValueCreateParams)` sends `POST` there and returns `BetaProjectTagValue`, and `list(ValueListParams)` sends `GET` and returns `Page<BetaProjectTagValue>`. No update method and no delete method exist on this resource.

```rust
// params: ValueCreateParams
client
    .beta()
    .organization()
    .apps()
    .project_tag_keys()
    .values()
    .create(params)
    .await
// returns BetaProjectTagValue
```